**One request pattern for Compliance API deletes**

A script that deletes Claude Enterprise chats, files, project documents, or projects can reuse one request shape and swap only the URL. It uses the `DELETE` method, the version header, and a Compliance Access Key scoped with `delete:compliance_user_data`. Have explicit authorization before running it, because the result is irreversible. For a chat, which is removed along with its messages and attached files, the cURL call looks like this:

```bash
curl -X DELETE "https://api.anthropic.com/v1/compliance/apps/chats/$CHAT_ID" \
  -H "x-api-key: $ANTHROPIC_COMPLIANCE_ACCESS_KEY" \
  -H "anthropic-version: 2026-10-21"
```

That URL is the Compliance API's Delete chat endpoint.